# Worked example: reading a paused response

A developer asks `claude-opus-5-6` on the Claude API for the top 5 customers by revenue. The request uses programmatic tool calling, so Claude calls the developer's `query_database` tool from code in a code execution container (version `code_execution_20260120` or later is required). The API pauses and returns:

```json
{
  "role": "assistant",
  "content": [
    {
      "type": "server_tool_use",
      "id": "srvtoolu_abc123",
      "name": "code_execution",
      "input": {
        "code": "import json\n\nrows = json.loads(await query_database({'sql': '<sql>'}))\ntop_customers = sorted(rows, key=lambda x: x['revenue'], reverse=True)[:5]\nprint(f'Top 5 customers: {top_customers}')"
      }
    },
    {
      "type": "tool_use",
      "id": "toolu_def456",
      "name": "query_database",
      "input": { "sql": "<sql>" },
      "caller": { "type": "code_execution_20260120", "tool_id": "srvtoolu_abc123" }
    }
  ],
  "container": { "id": "container_xyz789", "expires_at": "2026-01-20T14:30:00Z" },
  "stop_reason": "tool_use"
}
```

**What is waiting?** The script in `input.code` of the `server_tool_use` block is suspended at its `await`, and `stop_reason: "tool_use"` signals that the developer owes a result.

**Which run asked?** The call `toolu_def456` has `caller.tool_id` equal to `srvtoolu_abc123`, the `id` of the `server_tool_use` block, which ties the call to that run.

**Where is the state?** It lives in `container_xyz789`. No container was reused, so this request got a new one, and passing its ID back on the next request keeps state.

**Is 14:30 the deadline?** No. About 4 minutes after the code made the call, it times out and `TimeoutError` is raised inside the script. That countdown began before this response arrived, and `expires_at` lands after the timeout.

**Is 14:30 the container's end?** Also no. `expires_at` is a shorter rolling value. The container expires 30 days after creation, and although roughly 5 idle minutes cause a checkpoint, a request with its ID within those 30 days restores it.